At a university, Mei-Ling schedules a nightly job that resets the install default on dozens of departmental plugin catalogs. A colleague's job runs at the same hour, creating and deleting things through the same API. She wants to know how fast her job can safely go.

The Update Plugin Marketplace endpoint (`POST /v1/organizations/plugin_marketplaces/{marketplace_id}`) of the Claude Enterprise Plugins API allows 60 requests per minute per organization. That allowance is not hers alone: it is shared by every Plugins API request that creates, changes, or deletes something. Her colleague's writes count against the same 60, and since the limit is counted for the organization, both jobs draw on one budget. Mei-Ling can pace her updates so the two jobs together stay at or under 60 write requests in any minute, or move her job to a different hour.